**Two causes behind the same 400 in a homework helper**

A homework-help service sees 400 errors from two code paths: a "resume session" path that replays stored messages, and an experiment that switches to Claude Sonnet 4.5. Both involve threshold compaction (beta `compact-2026-01-12`) on Claude API message threads (beta `message-threads-2026-08-12`).

The resume path replays a `compaction` block, the stored summary, without the edit. Every request containing such a block has to send it, in the form threads accept:

```json
"context_management": {
  "edits": [{ "type": "compact_20260112", "pause_after_compaction": true }]
}
```

The experiment has the reverse problem: it sends the edit to a model that lacks threshold compaction. Claude Opus 4.5, Claude Sonnet 4.5, and Claude Haiku 4.5 return a 400 error for a request with the edit. A supported model, such as `claude-opus-5-6` or `claude-sonnet-4-6`, resolves that path.